A podcast production tool attaches episode transcripts to Claude Managed Agents (beta) sessions so that an agent can draft show notes. The developer wants transcripts sorted into folders by season, and wonders whether he must create those folders first and what happens if he gives no location.

The location comes from `mount_path`, an optional field on the `file` resource. When set, it should be an absolute path, and it is rooted under `/mnt/session/uploads/`. Parent directories are created automatically, so no setup step is needed. When omitted, the file lands at `/mnt/session/uploads/<file_id>`, named after its Files API ID.

Both forms in TypeScript, for two uploaded files:

```ts
resources: [
  { type: "file", file_id: ep1.id, mount_path: "/season2/ep1.txt" },
  { type: "file", file_id: ep2.id },
]
```

The first transcript appears at `/mnt/session/uploads/season2/ep1.txt`. The second appears directly under `/mnt/session/uploads/`, with its file ID as the name.